**Migrating from the built-in `docx` Skill to our own. How much of the request changes?**

*Experienced with the Claude Messages API, just scoping the work.*

Only the values inside the Skill entry. Anthropic's pre-built Agent Skills and custom Agent Skills share one integration shape: an identical `container` structure, the same need for the code execution tool, and the same execution environment. In Python, the swap is:

```python
# before
container={"skills": [{"type": "anthropic", "skill_id": "docx", "version": "latest"}]}
# after
container={"skills": [{"type": "custom",
    "skill_id": "skill_01AbCdEfGhIjKlMnOpQrStUv", "version": "latest"}]}
```

What does shift is origin and upkeep. Anthropic builds and maintains its Skills, whereas you upload and manage yours through the Skills API.